A draft pull request that receives no review from Claude is not necessarily a sign of a broken Claude Code GitHub Action setup: drafts are among the pull requests that Claude skips. For the pull requests it does review, the review appears on the pull request. This is how the pull request review workflow behaves, which you get by keeping it selected while running `/install-github-app` in Claude Code.